A customer insists on 3 November, and the estimator suspects the shop cannot do it. He needs something better to say than a bare no.

The quote-build skill in Anthropic's Claude for Manufacturing plugin tells Claude to state that the date cannot be met and to give the earliest one that can. Silently promising an impossible date, the skill says, is the failure this step exists to prevent, while a realistic alternative gives the estimator a commercial conversation he can actually have. In its sample wording, 3 November is not achievable because Cell B is loaded to 92% through late October and the 6061-T6 is on a four-week lead time with no order placed. It continues: "The earliest defensible date is 21 November, assuming material is ordered this week." If 3 November is firm, the sample suggests flagging to scheduling what gets displaced.